**We're deciding between pointing Claude Desktop straight at the Anthropic API and sending it through the LLM gateway we already run. How does data handling differ?**

Both are valid targets for Claude Desktop on third-party (3P), the deployment mode where you choose the inference provider. With the Anthropic API, Anthropic processes conversation data under your organization's Anthropic agreement. With an LLM gateway that you operate, there is no single answer: handling depends on the upstream provider the gateway routes each request to. If your gateway forwards some requests to one provider and others to a different one, each request falls under the handling of the provider it reaches, so look at your routing rules to know what applies.